**Filling out a PDF form**

For filling in a PDF form, the best tools are pdf-lib, a JavaScript library, or pypdf, a Python library, according to the `pdf` skill in the research-agent demo of Anthropic's claude-agent-sdk-demos repository. The skill's main guide leaves the procedure to a separate document. Claude is directed to read that document and follow its instructions when a form has to be completed, and the document is the skill's forms.md file.